An engineering manager is preparing for a planning meeting. Her director doubts that a team can let an AI write most of its code and still lead on output, and she wants a real company to point to.

Anthropic's case study of Deepgram, a startup that builds speech models, offers one. Deepgram's restaurant and drive-thru team, its most productive engineering group, ran roughly 95% Claude-written code. One new hire shipped 40+ substantial pull requests in six weeks.

She should present the numbers with their limits. The 95% figure describes that one team, not all of Deepgram. People also stayed accountable: every production change carried human sign-off, and every deliverable had one responsible human. The default loop ran through Claude Code, where engineers started in plan mode, iterated until the plan was right, and then let Claude execute and verify.